Imagine with Claude was a preview from Anthropic, described as a new way for Claude to build visuals in real time, without any code. Anthropic showed it in the fall before March 2026. On March 12, 2026, the company said it was bringing a version of Imagine with Claude, in beta, to Claude's chat conversations, where it takes the form of in-line interactive charts, diagrams and visualizations.